**Design note: where connector authentication is decided in Claude**

On Team and Enterprise plans, Enterprise-managed auth lets admins provision connector access centrally. How a given member ends up connected depends on settings in a few places.

**At the connector.** Each connector has one identity source at a time: IdP-managed, where the identity provider signs users in, or Claude-issued (beta), where Claude does. An admin can change the identity source later on the same setup screen.

**At the role.** An admin can begin from a custom role in Organization settings > Roles instead of from a connector. The role's Connectors tab has a setting called "How members connect", which governs how that role's members authenticate, either across every connector at once or per connector:

- *Individually*: members sign in with their own accounts.
- *Managed authorization*: members connect through whichever identity source is set for each connector.
- *Set per connector*: the admin chooses separately for each connector.

The role picks the manner of connecting, while the identity source stays a property of the connector.

**When both methods are on.** A connector can have Browser sign-in and Managed authorization enabled together. Claude attempts Managed authorization first and, should that fail, prompts the user to sign in individually. An identity provider problem therefore doesn't lock members out while it is being fixed.

**Outside the managed set.** Enterprise-managed auth handles the connectors that the admin enables for the organization. Individuals can still add personal connectors on top, connecting further services for their own use.